**Planning for an async call that comes at turn ten**

A conversation may run for many turns before any tool is slow enough to answer asynchronously. Editing `tools` at that point affects prompt caching and preserved thinking on the Claude API, so prepare on the very first request and stay consistent on every later one that sends `tools`. As long as `messages` contain a running result or a late result, finished calls included, the request needs one particular entry. That entry is the wait tool, `wait_20261101`.